Up to 2.5x faster generation of output tokens became possible on Claude Opus 4.6 on February 7, 2026, in exchange for premium pricing. The capability arrived as a research preview, and developers who wanted it at launch had to go through a waitlist. Anthropic named the feature fast mode, and Claude API requests control it with the `speed` parameter.